Redundancy in guideline checks is the reason two agents audit for compliance with the CLAUDE.md guideline files. A single agent looks for obvious bugs and restricts itself to the changed code, while another draws context from git blame and history. The number of confidence scorers varies, since every issue gets a scorer of its own for independent scoring. This 2x, 1x, 1x and Nx arrangement is the agent architecture of Anthropic's Code Review Plugin, which reviews pull requests through `/code-review`.